**Looking up dreams from Go: one by ID or a page of them**

Whether the dream's ID is known decides which call to make in anthropic-sdk-go. With an ID, a GET on /v1/dreams/{dream_id} yields that one dream as `*anthropic.BetaDream`, and the method for it is `client.Beta.Dreams.Get`. Without an ID, a GET on /v1/dreams yields a page of dreams typed `*pagination.PageCursor[anthropic.BetaDream]`, which comes from `client.Beta.Dreams.List`. The Dreams service is part of the Go SDK's beta namespace.

```go
client.Beta.Dreams.Get(ctx context.Context, dreamID string, query anthropic.BetaDreamGetParams) (*anthropic.BetaDream, error)
client.Beta.Dreams.List(ctx context.Context, params anthropic.BetaDreamListParams) (*pagination.PageCursor[anthropic.BetaDream], error)
```